**The `ofid_` reference ID for Claude connector support**

The `ofid_` reference ID is the identifier to include in a support request about a Claude connector failure. It comes into play with errors such as "Couldn't reach the MCP server" and "Authorization failed," which Claude can show when connecting to an MCP (Model Context Protocol) server. Troubleshooting these two errors includes DNS resolution checks and OAuth discovery diagnostics, along with finding this ID.